Kenji looks after a Mac meeting app that his team shipped some time ago on Zoom's SDK. Before the next upgrade he wants to know which parts of Zoom's Mac interfaces tend to change, so his review time goes to the right places.

The partner-built Zoom plugin for Claude keeps a macOS Reference Map for the Zoom Meeting SDK for macOS, and it names two drift signals, signs that the SDK is moving on from what was recorded. The first reads "Frequent growth in `globals*` and controller interfaces." The second reads "Added AI Companion and smart-summary-related surfaces across recent versions."

For Kenji, that means comparing the `globals*` pages and controller interfaces in Zoom's API reference against what his app was built on, then checking for AI Companion and smart summary interfaces that recent versions added.